Section 3 of the Anthropic SDK for Rust's Individual Contributor License Agreement v2.2 includes a termination rule for patent licenses. It applies if any entity institutes patent litigation, including a cross-claim or counterclaim, against the Contributor or any other entity, alleging that the Contribution or the Work (the Anthropic product contributed to) constitutes direct or contributory patent infringement. Any patent licenses granted to the suing entity under the Agreement for that Contribution or Work then terminate as of the date the litigation is filed.